An escape-room company is closing for a long renovation. Its booking assistant's private connection from Claude to the puzzle-reset tools runs under Docker Compose, and the developer wants no credentials left behind but hopes to rebuild quickly on reopening.

The connection is an MCP tunnel on Claude Platform (research preview), and decommissioning takes three steps. First, stop the stack:

```bash
docker compose down
```

Second, archive the tunnel from the **MCP tunnels** list in the Claude Console. Third, delete the directory holding private keys and certificates:

```bash
sudo rm -rf data
```

In the programmatic flow this also removes the token in `data/tunnel-token`. In the manual flow the token lives in the shell environment instead. `config/` and `docker-compose.yaml` contain no secrets, so the developer keeps them for re-provisioning. Claude Enterprise has its own removal steps.